**The agreement never mentions parking. What should Claude write?**

*I ask Claude for parking terms in every sublease summary, but half the agreements say nothing about parking. I don't want a guess, and I don't want an intro sentence ahead of the summary either.*

Two short instructions in the user prompt address both. The prompt in Anthropic's legal summarization guide includes this line:

```text
If any information is not explicitly stated in the document, note it as "Not specified". Do not preamble.
```

The first sentence gives Claude a fixed placeholder to use when the document is silent, so a missing parking clause should appear as "Not specified" instead of a filled-in detail. The second tells Claude to skip introductory text and start with the summary itself. Place the line after your format example and before the agreement text.